**Deploying where downloads.claude.ai can't be allowed**

*Our network team won't open `downloads.claude.ai`. Is Claude Desktop on third-party (3P) a dead end for us? Some machines already have it installed.*

You can still deploy it by using the offline installer. Claude Desktop on 3P normally downloads two components from that host whenever a device lacks the versions it needs: the VM workspace bundle and the Claude CLI binary, which is the agent helper that runs chats, tasks, and Code sessions. The offline installer includes both.

Devices that already have the standard package need a platform-specific procedure. On Windows, follow the steps for replacing the standard package with the offline package. On Linux, follow the steps for switching between the standard and offline packages.